**Two ways the run-before-commit instruction goes missing in Claude Code**

Since v2.1.286, Claude Code can instruct Claude to run a `verify` or `simplify` skill ahead of each commit, but two choices suppress that. The first is blocking Claude from invoking the skill, for example through the frontmatter line `disable-model-invocation: true`. The second has a wider reach: it strips out the rest of the built-in commit and PR guidance along with this one instruction. That broader choice is turning off `includeGitInstructions`. Both conditions are evaluated at the start of the session.